**A one-line task that reveals where tool calls execute**

Kernel details differ by machine, which makes them a quick way to confirm that a self-hosted sandbox in Claude Managed Agents (beta) is running tools on your host. Send the session this message:

```text
Write the output of "uname -a" to hello.txt in your working directory.
```

Then open the file on the worker host and compare it with that host's kernel. A self-written worker on Claude Models on Google Cloud (Anthropic managed) leaves it in its own working directory. An `ant` worker using the quickstart directories leaves it where `cat /workspace/hello.txt` (Linux) or `cat ~/workspace/hello.txt` (macOS) reads it.